An application security lead notices that the list of open issues shrank overnight. He wants to know whether they were repaired, waved away or erased.

For Claude Code Security vulnerability findings, the Compliance API's activity feed (`GET /v1/compliance/activities`) has three types:

- `claude_code_security_vulnerability_updated` is recorded when a finding is dismissed, restored, marked fixed or reopened.
- `claude_code_security_vulnerability_deleted` is recorded when a finding is permanently deleted.
- `claude_code_security_vulnerability_fix_session_created` is recorded when a Claude Code remediation session is created for a finding.

He passes all three as `activity_types[]` values:

```http
GET /v1/compliance/activities?activity_types[]=claude_code_security_vulnerability_updated&activity_types[]=claude_code_security_vulnerability_deleted&activity_types[]=claude_code_security_vulnerability_fix_session_created
```

Dismissing a finding and marking it fixed share the `updated` type, whereas permanent removal has its own. The fix-session type shows that a remediation session was created; marking the finding fixed is logged under `updated`.